**Q: I'm adding a cleanup method to an async class in anthropics/anthropic-sdk-python. It should be `aclose()`, right?**

No. The repository's CLAUDE.md contributor guide says that a method on an `Async*` class keeps the name of the sync method it mirrors. The async client's method is `AsyncAnthropic.close()`, not `aclose()`, and the guide tells contributors not to use the `a<name>` pattern. Sync and async are separate classes in this SDK, such as `Anthropic` and `AsyncAnthropic`, with the same shape. You will still see `aclose` in the code, but only where an outside protocol names that method, such as `httpx2.AsyncByteStream`. Unless your class implements a protocol of that kind, give the async method the sync method's name.